**Q: My boss asked whether AI assistants mention our brand when people ask them questions. Is it true the Ubersuggest plugin for Claude reports on that?**

It's true. The feature is called AI Search Visibility, and the Ubersuggest plugin's Claude marketplace listing describes it as a way to "see how your brand appears in AI assistant answers, with per-prompt visibility reports." Per-prompt means that visibility is reported for individual prompts, the questions or requests put to an assistant. The plugin's listed tools include three that begin with the brand prefix: `brand_config`, `brand_prompts` and `brand_visibility_overview`. You need to connect an Ubersuggest account, and data access follows the limits of that account's plan.